**I typed "improve the search endpoint" into Claude Code on the web. A teammate said that's a weak prompt for a cloud session. What should I write instead?**

Your teammate has a point. A cloud session is a Claude Code session that runs on cloud infrastructure and works independently on your GitHub repository, so spell out success criteria rather than vague goals like "improve" or "fix." Describe outcomes that can be checked:

```
Add rate limiting to the /api/search endpoint.

The rate limiter should:
- Allow 100 requests per minute per API key
- Return 429 status when limit exceeded
- Reset limits after 60 seconds
- Track different API keys independently
```

Each line gives Claude a concrete target to work toward after you leave the page.